**Q: Can I model MCP's sampling `stopReason` as a closed enum? What are the values?**

A closed enum would be too strict. In Model Context Protocol (MCP) version 2026-07-28, `stopReason` on `CreateMessageResult` (the client's reply to `sampling/createMessage`) is an open string, so provider-specific stop reasons are allowed. It is also optional: it gives the reason sampling stopped, if known.

The four standard values are:

- `"endTurn"`: the assistant's turn ended naturally
- `"stopSequence"`: a stop sequence was encountered
- `"maxTokens"`: the maximum token limit was reached
- `"toolUse"`: the model wants to use one or more tools

Handle those four, then add branches for an unfamiliar string and for an absent field. `CreateMessageResult` is deprecated as of protocol version 2026-07-28 (SEP-2577) and remains in the specification for at least twelve months.